**I thought the rubric was an optional extra when defining an outcome up front. My Claude Managed Agents create call says otherwise with a 400. What gives?**

The rubric is mandatory there. When `initial_events`, the list of events sent to a Claude Managed Agents (beta) session at creation, contains a `user.define_outcome` event with no `rubric`, the create request is rejected with a 400 status and no session is created. Add a `rubric` to the event and resend.

Seeding doesn't loosen or tighten the event's acceptance conditions: a `user.define_outcome` in `initial_events` is accepted under the same conditions as one sent to a session that already exists. If the 400 persists after adding the rubric, check that the list has only one `user.define_outcome` event, since more than one also returns a 400.